**Three availability facts about Claude's token-spend control**

Eligibility for HIPAA readiness is one attribute of the Claude Platform feature that adjusts how many tokens Claude spends on a response. Eligibility for zero data retention is a second, and it carries a caveat, since restrictions apply to Covered Models. The third attribute is limited reach: the feature exists on select models, so support has to be checked for the model in use. All three describe the effort parameter.